Rome2Rio is one of the plugins listed in the Claude marketplace on claude.com. Its page carries the tagline "Discover how to get anywhere" and describes the plugin as something that "helps you figure out how to get anywhere in the world." A button labeled "Add to Claude" appears on the listing, and that button is how a user adds the plugin to Claude.